Women's and men's styles in the U.S. were the scope of J.Crew's AI stylist on its launch day, November 12, 2026. A U.S. customer shopping either range on JCrew.com could ask for complete outfits from the tool, which J.Crew built with Anthropic's Claude models and calls Style Advisor.